Every November, an infrastructure engineer at an online electronics store used to watch the site slow down and add capacity by hand. This year part of the stack is in the cloud and holiday capacity is planned ahead. He wants to know how that progress counts toward AI readiness.

Anthropic's Enterprise AI Transformation Guide for Retail scores this as peak season resilience, one of eight dimensions in its readiness matrix. Systems that strain during holidays with manual scaling rate 1-2 ("Building foundation"). Some cloud infrastructure and planned capacity rate 3-4 ("Growing capability"). Auto-scaling with proven Black Friday/Cyber Monday performance rates 5-6 ("Transformation ready").

His store has moved from the first level to the second, so he scores it 3 or 4. The top level asks for auto-scaling and for performance already proven on those peak days.